An open-source maintainer, Kwame, wants the security review to be posted by one job and the suggested fixes to be drafted afterwards by another. He wonders how the findings travel between the two jobs and who can see them.

In the Claude Security GitHub Action, this split is set with an input:

```yaml
        with:
          suggest_patches: later
```

The value `later` leaves suggested fixes to a second job. Where a finding needs a new fix, an artifact hands the report to that second job. The artifact is kept for one day.

Anyone who can read the repository can download the artifact. Kwame should weigh that before choosing `later`, because a report handed to a second job can show a credential from his code: masking is a model's best effort.